Lena, a freelance developer, juggles four client conversations with Claude Code in Claude Desktop on her Mac, and clicking through the sidebar slows her down. In the Code tab, each conversation is a session with its own chat history, and sessions have their own keys:

| macOS keys | Action |
| - | - |
| Cmd+N | Start a new session |
| Cmd+W | Close the session |
| Ctrl+Tab / Ctrl+Shift+Tab | Switch between sessions |
| Cmd+Shift+] / Cmd+Shift+[ | Go to the next or previous session |
| Cmd+Ctrl+W | Take the focused session out of split view |

If Lena works on Windows or Linux, she presses Ctrl in place of Cmd and Ctrl+Alt in place of Cmd+Ctrl. The Ctrl+Tab pair stays the same everywhere.